**Q: We have plenty of skeptical professors where I work. How did Syracuse University get its faculty on board with Claude?**

Anthropic's case study describes two measures. Syracuse launched voluntary AI workshops, which regularly draw 200 to 500 participants per session. It also created Communities of Practice, open forums where faculty and staff talk through concerns ranging from academic integrity to mental health.

One faculty member who had first described AI as "ruining education" later sent a note saying she was excited about the future. Chief Digital Officer Jeff Rubin said, "I think it's because she was heard." In his view faculty get overlooked: "People are so focused on the students, they're forgetting: we've got to educate the educators."